**Q: I'm starting Claude Academy's AI Capabilities and Limitations course and hit the term "Working Memory." Is that like the model's long-term knowledge?**

No. In that course, Working Memory is the property that an AI model has a fixed-size workspace called the context window. Everything the model is paying attention to lives inside that workspace. It can attend to what is in the window, and it cannot attend to anything outside it. Picture a container with a set capacity: material you have placed inside is available for the model's next response, while material outside has no effect on that response. The fixed size matters most for long documents, long conversations, and work that spans separate sessions.